**Blocked local listeners and MCP OAuth**

Security software or a sandbox policy that forbids processes from listening on `127.0.0.1` can stop Claude Code from signing in to remote MCP servers that use OAuth. The sign-in depends on a local listener that catches the callback, so Claude Code must be able to bind a local port. Grant it that ability, then try again, for instance by picking the server in `/mcp`. The message that signals this failure is `No available ports for OAuth redirect`.